**Middle-clicking a point or an element**

When a browser action in the Claude beta Messages API needs a middle-click, the target may be a coordinate in the viewport or an element identified by reference. An element reference is a value such as `"ref_7"` returned by an earlier `read_page` or `find` result. The `browser` toolset handles this action with the tool named `middle_click`, whose input is typed `BetaBrowserMiddleClickInput`.

```
name: "middle_click"
toolset_name: "browser"
input: BetaBrowserMiddleClickInput
```